# Design note: Claude Code OpenTelemetry events as an audit trail

**Data source.** OpenTelemetry events are the audit data source for Claude Code activity. They can be sent to a Security Information and Event Management (SIEM) platform, so an audit pipeline starts from the events that Claude Code exports through the logs/events protocol.

**Identity on each event.** The standard attributes, which appear on every event, carry identity at two levels:

| Attribute | When it appears |
| - | - |
| `user.id`, `session.id` | On each event, with `session.id` set per session |
| `user.email`, `user.account_uuid`, `user.account_id`, `organization.id` | When the user is signed in with a Claude account or, in a cloud session, when the session's own credentials carry them |

**A caution about `user.id`.** This attribute is an installation-scoped identifier, so a pipeline shouldn't assume that it names a person. The exception is a session signed in to a Claude apps gateway through `/login`, where `user.id` is the identity provider (IdP) subject from the gateway-issued token.

**Who an action belongs to.** When a developer starts a session, the MCP tool calls, Bash commands, and file edits in it are attributed to that developer. Claude Code doesn't act under a separate service account in such a session, so the pipeline has no service account to map back to a person.

**Exception.** In Claude Tag channel sessions, Claude works as the organization's shared identity instead. Rules that tie an action to an individual developer need to treat those sessions separately.